A 403 `permission_error` from Claude Platform on AWS may name an STS action along with an IAM principal. The remedy is to give that principal the pair of actions `sts:GetWebIdentityToken` and `sts:TagGetWebIdentityToken`, even if only one appears in the error. These two belong to a set of three permissions that every API caller requires. The third, granted on the workspace being called, is `aws-external-anthropic:CreateInference`.